A logistics company runs a freight-quoting assistant on Claude and keeps its safety data in its own Amazon S3 bucket. The developer wants conversation transcripts delivered to an analytics bucket and the files for safety review delivered to a second bucket, or failing that, just the transcripts.

Neither arrangement is available. Enterprise Frontier Safeguards (EFS), which is in beta, offers customer-owned storage, meaning a bucket in your own cloud account that holds a workspace's Sealed Safety Data. That bucket can also receive the workspace's Transcripts and Safety Cases, but the two always travel together: they land in one bucket, and you can't select one without the other.

The developer should plan for a single destination. The setup has two steps in a fixed order. First, confirm that the bucket is able to receive Transcripts and Safety Cases. Second, select that bucket for the workspace.